A furniture company's pipeline has Claude generate a parts glossary, then write assembly instructions that draw on it. To save time, the eval runner creates the glossary once and reuses it. The developer raised the repeat count from two to ten and now trusts the tight numbers.

Those numbers cover only part of the variation. Reps, the repeated runs of each eval prompt, tighten only the noise they re-sample. Here all ten reps share one glossary, so they re-sample the instruction-writing step while the variance of the glossary build stays untouched, however many reps are run.

This matters when hill-climbing, that is, comparing rounds of changes against the eval. Where a stochastic build sits between the change and the score, a no-change control run has to re-run the build and not just the scorer.